At the end of the month, Priyanka, who keeps the books for her brother's language-tutoring business on Kajabi, wants to understand who has been buying and how the money looks. She is already in a conversation with Claude and would prefer to stay there.

The Kajabi connector for Claude has read tools for this kind of question. Its listing names three: `search_contacts`, `list_orders` and `get_site_summary`. The listing says these tools help users analyze their audience and revenue without leaving Claude. With the connector added from the Claude marketplace, Priyanka can ask about the business's contacts, its orders or the site as a whole, and Claude has a read tool named for each: `search_contacts` for contacts, `list_orders` for orders and `get_site_summary` for the site summary.